Claim-Evidence-Reasoning (CER) is the structured writing format that the science reference of Anthropic's `k12-lesson-plan-creation` skill lists as a non-negotiable for grades 3–5. It is required in every lesson that involves investigation. A student's response counts as complete only when it includes evidence from the investigation and reasoning that connects that evidence to a science idea.